"Which of our models can write faster if we pay extra?" asks the product manager of a subtitle-translation service. The codebase calls several Claude models, and the engineer needs a list before answering.

The option in question is fast mode, which offers up to 2.5x higher output tokens per second at premium pricing. Its status is set per model:

| Model | Fast mode status |
| --- | --- |
| Claude Fable 5.2 | Available |
| Claude Mythos 5.2 | Available |
| Claude Opus 5.5 | Available |
| Claude Opus 5.6 | Available on Claude Models on Google Cloud (Anthropic managed) and Claude Models on Google Cloud (Google managed) |
| Claude Opus 5 | Research preview |

If the service's Claude Opus 5.6 traffic needs the higher speed, it belongs on one of those two Google Cloud platforms. The engineer should also confirm each model's availability on the platform in use and whether it needs the `fast-mode-2026-02-01` beta header.